**Help! I pushed our new Claude Desktop policy and now staff see "Sign-in is blocked by this device’s configuration". What did I break?**

Look at `forceLoginOrgUUID`, the Claude Desktop policy key that restricts sign-in to your organization. When it's deployed with a value that Claude Desktop can't read as an organization ID, nobody can use the app on that computer, and members see exactly that message.

Ask an Owner to copy the organization ID from claude.ai admin settings, then redeploy the macOS configuration profile or Windows registry value. Claude Desktop applies the key when it starts, so quit the app and open it again. The key is part of Anthropic's sample policy for Cowork (local mode) under the HIPAA configuration on Claude Enterprise, and its value should be checked before each deployment.